**stop_reason: "tool_use" in the Claude API**

`stop_reason: "tool_use"` in a response means that Claude wants a tool, a developer-defined function, to be run. The response carries a `tool_use` content block naming the tool and its input. The developer's code executes the function and sends the output back as a tool result: a user message with a `tool_result` block tied to the call's id. In this TypeScript, `runTool` is the developer's function that executes a tool by name.

```typescript
messages.push({ role: "assistant", content: response.content });

const toolResults = response.content
  .filter((block) => block.type === "tool_use")
  .map((block) => ({
    type: "tool_result",
    tool_use_id: block.id,
    content: runTool(block.name, block.input),
  }));

messages.push({ role: "user", content: toolResults });
```